At a regional library network, a systems administrator has been handed a TypeScript server to deploy and cannot tell which file to start or which folder holds the editable code. The developer said the project follows the layout from Anthropic's mcp-builder skill.

That skill's Node/TypeScript MCP server guide, which covers v1 of `@modelcontextprotocol/sdk`, lays out the top level like this:

```
{service}-mcp-server/
├── package.json
├── tsconfig.json
├── README.md
├── src/
└── dist/
```

Three files sit at the root: `package.json`, `tsconfig.json` and `README.md`. The `src/` folder holds the TypeScript source code. The `dist/` folder holds the built JavaScript files, and its entry point is `dist/index.js`. The administrator should therefore look to `dist/index.js` as the entry point of the built server, while changes to the code are made under `src/`. The root folder carries the server's name in the `{service}-mcp-server` form. New servers should follow the v2 guide.